Why would the same address show up in a log under two different request types? Olena, a support analyst going through a customer's request history, sees one Claude API URL ending in `/certificates` appear sometimes with POST and sometimes with GET, and wonders whether one is a mistake.

Neither is. Among the Claude API's organization MCP Tunnels endpoints, that single path serves two operations, and the HTTP method picks which one runs:

```
POST /v1/organizations/tunnels/{tunnel_id}/certificates
GET /v1/organizations/tunnels/{tunnel_id}/certificates
```

The POST form is Create Tunnel Certificate. The GET form is List Tunnel Certificates. `{tunnel_id}` is where the tunnel's identifier goes in both. Olena can sort the log lines by method to split creation calls from listing calls. Her reply to the customer should also mention that the Claude API reference marks both operations as deprecated.